Keys in the Code Modernization plugin's early-access live progress pane work in two different places. Hotkeys work in the band above the prompt: these are the rule review deck's digits, typed from an empty prompt. The pane's own buttons are pressed by clicking, or by `ctrl+x tab` to give the pane the keyboard, followed by Tab and Enter. Where the terminal is tall enough, the pane prints this as a hint under its buttons.